**Q: Scorecard columns in metrics-review? And what are the status values?**

The Metric Scorecard in the metrics-review skill, from Anthropic's Product Management plugin, is a table designed for quick scanning. It has six columns: Metric, Current, Previous, Change, Target and Status. The template looks like this:

```
| Metric | Current | Previous | Change | Target | Status |
|---|---|---|---|---|---|
| [Metric] | [Value] | [Value] | [+/- %] | [Target] | [On track / At risk / Miss] |
```

Change is expressed as a positive or negative percentage. Status takes one of three values: On track, At risk or Miss. Each row therefore shows a metric's current and previous values next to its target and its status.